**Finding every call that needs your answer**

Imagine that two calls need a developer's answer while a script is still computing. The thread keeps its `running` status, as it would if the agent were responding or the server were running another call. When that work can go no further without an answer, the thread goes idle and both calls are named in one array. In Claude Managed Agents with async tools (beta), that array is `stop_reason.event_ids`, and the stop reason is `requires_action`.